Two identifiers describe a Google service account in its identity token: a stable numeric ID and a readable address such as `inference-worker@my-project.iam.gserviceaccount.com`. A federation rule that lets Google Cloud workloads reach the Claude API through Workload Identity Federation should require both. The numeric ID also protects the rule if the account is deleted and a new one is later created with the same address, since Google never reuses IDs. The ID goes in `claims.sub`, and the address goes beside it in `claims.email`.